A head of legal operations is deciding whether her lawyers may reach the team's contracts from Claude. She has two questions: whose account the actions run under, and whether an assistant could change or sign an agreement.

Chamelio's listing on the Claude marketplace addresses both for its connector. Every tool in the Chamelio connector runs as the signed-in Chamelio user, so a lawyer using Claude acts as himself or herself in Chamelio, the platform for in-house legal teams. On the second question the listing states: "The connector never approves, signs, edits or deletes contracts." What Claude can do through the connector is search and read contracts, show tasks in progress, fetch download links for signed documents, delegate questions to the Chamelio agent, and start a new workflow run after confirming the values with the user.